The sprint board at a bike-rental app has a card reading "let the Claude agent query our internal dock-status server," estimated at one afternoon. The server is an MCP server on the company's private network, and the developer assumed he could begin the moment he picked up the card.

The matching feature is MCP tunnels on Claude Platform, which route traffic to MCP servers running in a private network. One step has to come before any setup: MCP tunnels are in research preview, and trying them requires requesting access. The form is at `https://claude.com/form/mcp-tunnels`.

He should submit that request first and then create the tunnel on the **MCP tunnels** page of the Claude Console. A team working in Claude Enterprise has separate guidance, titled MCP tunnels in Claude Enterprise.